**`egress.mode` depends on the network plugin to stop pings**

`egress.mode` sets what a self-hosted Claude Managed Agents sandbox can reach on Kubernetes, with the values `closed`, `publicInternet` and `gateway`. None of the three stops pings on a cluster whose network plugin lets them bypass network policies, as kube-router in k3s and some other plugins do. On such a cluster, sandbox code can place data in a ping and send it to any address. Test whether pings are blocked before you rely on the mode.